**Show me what a Zod-free tool definition looks like for Claude in TypeScript. Something trivial, like addition, is fine.**

Use `betaTool()` from Anthropic's TypeScript SDK. It defines a tool for the beta tool runner, which executes tools when Claude calls them:

```typescript
import { betaTool } from "@anthropic-ai/sdk/helpers/beta/json-schema";

const calculateSumTool = betaTool({
  name: "calculate_sum",
  description: "Add two numbers together",
  inputSchema: {
    type: "object",
    properties: {
      a: { type: "number" },
      b: { type: "number" }
    },
    required: ["a", "b"]
  },
  run: async (input) => String(input.a + input.b)
});
```

Four fields make up the definition: `name`, `description`, `inputSchema` as a JSON Schema object, and an async `run` function. `String()` is there because a numeric result must be returned as a string. Be aware that the `input` Claude generates isn't validated against the schema at runtime with `betaTool()`, so add checks inside `run` if your tool needs them.